**The `model` setting in Claude Code's `managed-settings.json`**

`model` is a setting in `managed-settings.json`, a file through which an organization can configure Claude Code. When `model` is set there, Claude Code CLI and IDE start on that model. The setting takes precedence over the default model that a Claude Enterprise organization chooses in Organization settings > Models, and the CLI and IDE ignore that default. The file applies only to sessions that run on a device that has it.